It is token rotation day for Ingrid, who runs infrastructure at a games studio. The collector that receives the studio's Claude spans has a new token, one old header is obsolete, and a third header should stay untouched.

The `headers` parameter of the Claude API's Update a Telemetry Destination endpoint, `POST /v1/organizations/telemetry_destinations/{destination_id}`, covers all three. A telemetry destination's headers are sent with every delivery, and the API merges the parameter into them by name, comparing names case-insensitively. A string value sets or replaces a header, a `null` value removes it, and omitted headers don't change.

```json
{
  "endpoint_url": "https://otel.example.com",
  "headers": {"x-collector-token": "NEW_TOKEN", "x-legacy-tag": null}
}
```

A request that sets a header value must also include `endpoint_url`, and the current URL is accepted, so Ingrid repeats it. The resulting header set must stay within the same limits as on create.